After each release of her Claude Code plugin, Chidi's users report that their saved lookup cache is gone. The plugin's hook writes the cache file next to its own scripts.

The location is the cause. `${CLAUDE_PLUGIN_ROOT}` is the variable for a Claude Code plugin's install directory, and every plugin version gets its own cache directory. When the plugin updates, the path changes, so state written under the earlier path isn't where the new version looks. A plugin shouldn't write state there.

Chidi keeps `${CLAUDE_PLUGIN_ROOT}` for pointing at files that ship with the plugin, such as `${CLAUDE_PLUGIN_ROOT}/server.js` or `${CLAUDE_PLUGIN_ROOT}/package.json`. The lookup cache moves to `${CLAUDE_PLUGIN_DATA}`, the plugin directory that survives updates.